A plugin sitting in a Claude Code dev-mods folder can be refused in its entirety by organization policy: its `bin/`, settings, monitors, themes, output styles, agents, commands, skills, MCP or LSP servers and command hooks all stay inactive, with the exception that a monitor armed before a later refusal keeps running. Outside such a folder, a plugin that lacks a hooks module, or whose module scans empty, passes because it holds no hook and no `$`. Both outcomes come from turning on `allowManagedModsOnly` in the built-in `sec-default` plugin.